Step 4 of the icd10-cm-skill (anthropics/healthcare repository) is a final check, in which Claude walks its draft list of ICD-10-CM codes once before answering. A code stays only if three things hold. The note shows the condition was evaluated, managed or treated at this visit. The specificity is exactly what the note documents, unspecified if undetailed and detailed if documented. And it is the only code for that diagnosis, at full billable length, taken from a lookup result. Where two codes describe the same diagnosis, one is deleted.